`Streaming` is the suffix that every streaming method in the Anthropic C# SDK carries in its name, as in `CreateStreaming`. The rule has no exception for methods that lack a non-streaming variant; they get the suffix too. Such methods return streams of response chunks from the Claude API, which generally correspond to SSE (server-sent events) or JSONL responses.